Ingrid, an audio engineer, wants to feed a session's sound into her own level meter and needs the bytes, their length and the sample rate. The Linux Video SDK session-join example in the Zoom plugin (GitHub repository anthropics/knowledge-work-plugins) shows how to read an `AudioRawData` object, the type passed to its raw audio callbacks. `GetBuffer()` gives a `char*` buffer, `GetBufferLen()` gives the length as an `unsigned int`, and `GetSampleRate()` gives the sample rate as an `unsigned int`.

```cpp
void BotDelegate::onMixedAudioRawDataReceived(AudioRawData* data_) {
    // Process mixed audio (all participants)
    // char* buffer = data_->GetBuffer();
    // unsigned int len = data_->GetBufferLen();
    // unsigned int sampleRate = data_->GetSampleRate();
}
```

All three calls are commented out in `onMixedAudioRawDataReceived`, the callback for mixed audio from all participants, so the example does nothing with the data as shipped. Ingrid uncomments the lines and passes the values to her meter.